**Our team lead keeps saying we need to go "multiplayer" with AI. Where can I learn why, and how we'd get ready?**

Look at "Building effective human-agent teams (beta)" on Claude Academy. It explores the benefits of moving from single-player to multiplayer AI, and it explains how to prepare your team for that shift, which matches both halves of your question. Note the beta label in its title. The resource belongs to a Claude Academy collection with almost the same name, "Building effective human-agent teams," where it appears under the heading "How human-agent teams work." That wider collection is about people and AI agents working together as one team.